To cut down on prompts, Farah wrote broad pre-approvals for shell commands in Claude Code. One wildcard pattern begins with `$HOME`, and another, on her Windows machine, names a tool by a backslash path. After an update, commands matching them were sometimes blocked.

Those patterns are allow rules, and Farah works in auto mode, where a safety check judges actions. Claude Code 2.1.326 (November 16, 2026) changed auto mode to ignore some wildcard shell allow rules, such as ones that name no program or that start with `$HOME`, so the safety check decides those commands. Auto mode also began judging wildcard allow rules whose program is a Windows backslash path, so those calls can be blocked.

Exact rules kept their allow, so Farah can spell out the Windows command in full. The release also noted a plan to restore rules starting with `.\`.